Some users of a virtual book club app say that entering a meeting feels slow, and the app's maintainer wants numbers. He would also like to log when someone pops the video into a floating window or tries to take over as host. The app uses the Zoom Meeting SDK Web Client View, whose `ZoomMtg` object delivers events through `inMeetingServiceListener`.

The Zoom plugin's Client View skill lists five events that cover this ground. `onJoinSpeed` carries join metrics, `onPictureInPicture` carries picture-in-picture (PiP) status, and `onClaimStatus` carries host claim status. The other two are `onVbStatusChange` for virtual background status and `onFocusModeStatusChange` for focus mode.

```javascript
ZoomMtg.inMeetingServiceListener('onJoinSpeed', (data) => {
  console.log('Join metrics:', data);
});

ZoomMtg.inMeetingServiceListener('onPictureInPicture', (data) => {
  console.log('PiP status:', data);
});

ZoomMtg.inMeetingServiceListener('onClaimStatus', (data) => {
  console.log('Host claim status:', data);
});
```

The remaining two events are registered in the same way.